**Q: We're curious whether a project tag key can be used beyond projects, like on chats. Is there a way to tell from the API? All our archived keys seem to say no.**

Look at `allow_on_chats_and_sessions`. This boolean on the `BetaProjectTagKey` object says whether the tag key is also allowed on chats and sessions. What you noticed is expected: the field is always `false` while the key is archived. To see which keys those are, check `archived_at`, which is `null` for an active key and a datetime for an archived one. Both fields come back from List Project Tag Keys (`GET /v1/organizations/apps/project_tag_keys`) in the Admin API for project tags, which is in beta for eligible Claude Enterprise organizations.